Ahead of a negotiation, a managing director expects his client to ask two "what if" questions: what happens if they pay more or save less than planned, and what happens if they pay in shares instead of cash.

The merger-model skill in the investment-banking plugin of Anthropic's anthropics/financial-services repository answers both in Step 5 with two sensitivity tables. Each cell shows accretion/dilution, the rise or fall in earnings per share.

The first table sets synergies against offer premium. Its columns are $0M, $25M, $50M, $75M and $100M of synergies, and its rows are premiums of 15%, 20%, 25% and 30%.

The second table varies the cash/stock mix. Its columns are 100% cash, 75/25, 50/50, 25/75 and 100% stock, and its rows are Year 1 and Year 2. The first table addresses price and savings, and the second addresses the form of payment.